**Q: Mac fleet, Jamf. Which preference domain does Claude Desktop read?**

Use `com.anthropic.claudefordesktop`. Claude Desktop on macOS reads its preferences from that domain, so build a configuration profile for it and deploy the profile through your MDM (mobile device management) tool. Jamf Pro works for this, as do Kandji and Microsoft Intune. You can target the profile at machines or at user groups, and the settings are then managed centrally with no user intervention. These system policies are for administrators on Team or Enterprise plans.

As an example of a profile entry, this one accepts logins from two organizations, with the JSON array stored as a string:

```xml
<key>forceLoginOrgUUID</key>
<string>["<uuid-1>","<uuid-2>"]</string>
```